**Q: Support wants to tell a customer to "unlink and relink" to troubleshoot. Our live Linked billing app has a homepage change awaiting Anthropic's approval. Safe?**

Hold off. Until Anthropic approves a change to a live Linked billing app (Claude Platform OAuth, beta), a customer who unlinks can link again only through a person on the app's **Test users** list. Unless someone on that list can link the customer's organization, it stays unlinked for now.

Customers who leave their link alone stay linked while the change waits, and the requests that you bill to them keep working. Tell support about one more restriction: if a spend cap is changed during this period, the change follows the rules for caps while testing.